**Different checks for production, staging and dev**

Production gets extra validation, staging the standard process, and dev only minimal checks, depending on the environment argument `$1` given to one example Claude Code deploy command. The git branch matters too: main or master requires approval, a feature branch triggers a warning about the target, and a hotfix is fast-tracked. If `npm test` fails, the command stops so the tests can be fixed first. These rules belong to the "Smart deployment workflow" example of conditional workflow branching in `advanced-workflows.md`, part of the command-development skill in Anthropic's plugin-dev plugin.